**Two values to gather before connecting Snowflake to Claude Tag**

An admin needs two values to connect Snowflake to Claude Tag: a programmatic access token from Snowflake, and the account's host, which looks like `yourorg-youraccount.snowflakecomputing.com`. Each has its own place in the connect form. The host is entered under **Allowed websites**, where a wildcard under `snowflakecomputing.com` can't be saved, and the token is entered under **Claude's programmatic access token**.